**Q: I keep forgetting to upgrade Claude Code through my package manager. Can it do that for me without touching my other packages?**

On Homebrew and WinGet it can. Set the environment variable `CLAUDE_CODE_PACKAGE_MANAGER_AUTO_UPDATE` to `1`. Claude Code then runs the upgrade in the background when a new version is available and shows a restart prompt on success. Only the Claude Code package is upgraded, so your other software is unaffected.

Two limits apply. On WinGet, the upgrade may fail while Claude Code is running because Windows locks the executable, and in that case Claude Code shows you the manual command. With apt, dnf, and apk, upgrades stay manual because those commands need elevated privileges.